# Questions and answers: what Claude Code subagent hooks send and receive

Claude Code runs `SubagentStart` hooks as a subagent is spawned or resumed, and `SubagentStop` hooks once it has finished responding.

**Can a hook send a subagent back to work?**
Yes, from `SubagentStop`, as with Stop hooks. One option is a block decision with a reason:

```json
{ "decision": "block", "reason": "The summary omits the failing tests" }
```

The other is `hookSpecificOutput.additionalContext`, with `hookEventName` set to `"SubagentStop"`. Either way the subagent receives the text and keeps running.

**How does a hook add context to the parent session instead?**
Text returned from `SubagentStop` is addressed to the subagent. After a foreground subagent returns, a `PostToolUse` hook on the `Agent` tool is the way to add context for the parent.

**Why isn't the report in `last_assistant_message`?**
From Claude Code v2.1.271, a subagent that runs with the `SubagentHandback` tool hands over its report by calling that tool before stopping. Only its closing text, if any, remains in `last_assistant_message`. The report is the call's `message` input, available as `tool_input.message` to a `PreToolUse` or `PostToolUse` hook matched on `SubagentHandback`.

**Do `background_tasks` and `session_crons` belong to the subagent?**
No. `SubagentStop` input includes these two arrays, which Stop hooks get as well, and both cover the parent session.

**Does a resumed subagent get the `SubagentStart` context twice?**
Not while the earlier copy of `additionalContext` is still in its context, since Claude Code skips the injection in that case. If auto-compaction has discarded the copy, the context returned by the next run goes in again.